Rafael manages endpoints for a company that already pushes Claude Code settings from the server side. Now that he has also placed the example HIPAA settings files on each laptop, he wonders whether he needs both, or whether he can delete the local copies.

He needs both. The HIPAA settings example README in the anthropics/claude-code repository lists server-managed settings among the things its files don't cover. If an organization also uses server-managed settings, an Owner should add the same keys there. The README also says to keep the file on each computer, because Cowork (local mode) reads only the managed settings on the computer. So Rafael asks an Owner to copy the keys from `settings-hipaa.json` into the server-managed settings, and he leaves `managed-settings.json` on every laptop. The documentation page "How Claude Code combines managed sources" explains which source applies.